**Q: I figured Claude Code would hook up to GoLand by itself whenever the IDE is open. It didn't, and when I tried `/ide` it said "No available IDEs detected". What now?**

An automatic connection depends on where you started Claude Code. If you expected one without running `/ide`, check that you launched `claude` from the JetBrains IDE's integrated terminal. From an external terminal, you connect by running `/ide` and selecting your IDE.

When `/ide` itself reports "No available IDEs detected", verify that the Claude Code plugin is both installed and enabled, then restart the IDE completely. On WSL2, the message usually comes from NAT networking or Windows Firewall blocking the connection to the Windows host.